Before checking servers for the Claude Desktop older-servers security change, an administrator of Claude Desktop on third-party (3P) has to locate the list of allowed hosts. With the Enterprise Admin Console, the route is **Organization settings**, then **Desktop 3P**, then **Capabilities**, then **Allowed egress hosts**. When reading the configuration directly, there are two names to search for: the earlier `coworkEgressAllowedHosts` and the current `allowedEgressHosts`.